Two screens in a museum's visitor app use Claude with tools. The chat screen should look up no more than one exhibit per reply and sometimes just talk. The "surprise me" screen must always produce a single lookup. The developer wonders whether these need two different mechanisms.

One flag in the Claude API covers both: `disable_parallel_tool_use: true`, set inside the `tool_choice` object. Its meaning changes with the `tool_choice` type. Under `auto`, Claude makes at most one tool call per response and can answer in plain text. Under `any` or `tool`, Claude calls exactly one tool.

The chat screen sends:

```json
{"type": "auto", "disable_parallel_tool_use": true}
```

The "surprise me" screen sends:

```json
{"type": "any", "disable_parallel_tool_use": true}
```

The second value needs a model that supports forced tool use, such as Claude Opus 5. Models without forced tool use return a 400 error for the `any` and `tool` types.